# Code review: porting a cURL call to the Claude Rust SDK

**What the change replaces.** The project called the Messages API from a shell script:

```bash
curl https://api.anthropic.com/v1/messages \
  -H "Authorization: Bearer $(ant auth print-credentials --access-token)" \
  -H "anthropic-version: 2026-10-21" \
  -H "content-type: application/json" \
  -d '{"model": "claude-opus-5-6", "max_tokens": 1024, "messages": [{"role": "user", "content": "Hello, Claude"}]}'
```

That script was correct. It targets `/v1/messages`, takes its access token from `ant` (Anthropic's CLI), and sends the version and content-type headers.

**The new code.**

```rust
use anthropic::{
    Client,
    types::messages::{MessageCreateParams, MessageParam, Model},
};

#[tokio::main]
async fn main() -> anthropic::Result<()> {
    let client = Client::from_env()?;
    let params = MessageCreateParams::builder()
        .model(Model::ClaudeOpus5_6)
        .max_tokens(1024)
        .messages([MessageParam::user("Hello, Claude")])
        .build();
    let message = client.messages().create(params).await?;
    println!("{}", message.text());
    Ok(())
}
```

**Comment 1: the request matches.** All three JSON fields survive the port. `Model::ClaudeOpus5_6` selects Claude Opus 5.6, the limit remains 1024 tokens, and `MessageParam::user` builds the user turn.

**Comment 2: error handling reads well.** Because `main` returns `anthropic::Result<()>`, the `?` after `Client::from_env()` and after the awaited `create` call passes failures up.

**Comment 3: the setup notes are incomplete.** They list only `cargo add anthropic`, which pulls the SDK crate from crates.io. The program uses `#[tokio::main]`, so please add the second command too:

```bash
cargo add tokio --features macros,rt-multi-thread
```

**Comment 4: record the release status.** The Rust SDK is in beta, and the README should say so.

Approved once comments 3 and 4 are addressed.